Henrik runs a strict shop and wants every push to wipe the slate clean. He set `reuse: false` on his rules in `.claude/approvals.yml`, then saw an old approval count again after a developer pushed a change and reverted it.

In Claude Approvals, `reuse` says which earlier approvals and classifier answers continue to count after a push. Even if the policy file omits the key or sets it to `false`, some approvals and answers can still count, including these:

* Earlier approvals and answers, if the push changes only files that no rule matches.
* An approval, a Code Review pass, or the answer of a `repo/` or `org/` classifier, if the diff returns to the version that it was given on.

Henrik hit the second case, because the revert brought the diff back to the version that had been approved.